A corporate development manager wants slides on "the usual suspects" in his industry for an internal planning session, with no purchase or investment in view. What has to be settled before work starts?

The competitive-analysis skill in Anthropic's anthropics/financial-services repository scopes a deck on four points. Scope: is there a single target company with competitors around it, or a multi-company side-by-side with no protagonist? Competitor set: named companies are used exactly, while a phrase like his leads Claude to propose a set and confirm it. Audience and depth: a quick read for someone already in the space, or a full primer, which determines whether market sizing, industry economics and history are needed. Investment context: whether bull/base/bear scenarios and signposts are wanted. That last step is skipped for a strategic review rather than an investment thesis, which is the manager's case.